**Got a 400 with `external_key_in_workspace_policy` trying to delete a key. What's blocking it?**

Your organization's Workspace Policy still lists that External Key as an allowed key. While it does, the Claude API won't let the key be deleted, and it won't let it be reconfigured either. The Delete External Key endpoint (`DELETE /v1/organizations/external_keys/{external_key_id}`) reports this with HTTP status 400 and the code `external_key_in_workspace_policy` in `error.details.error_code` of the response body. The block lasts as long as the policy lists the key as allowed, so repeating the request unchanged won't help. Note also that deletion is rejected if any workspace still references the external key config.